**Retiring a finished matter**

Once an engagement ends, its folder in Anthropic's employment-legal plugin (claude-for-legal repository) is relocated to `matters/_archived/<slug>/`, where `<slug>` is the matter's folder name. Ahead of the move, Claude is told to verify that `matters/<slug>/` is present and to log a "Closed" entry, dated today, in the matter's `history.md`. Should the finished matter also be the active one, the practice-level CLAUDE.md is updated to:

```
Active matter: none — practice-level context only
```

The command for all of this is `/employment-legal:matter-workspace close <slug>`.